# Incident review template, filled in: the cancelled pipeline

**Scenario.** A CI job was running `terraform apply` with the Anthropic Terraform provider (`anthropics/anthropic`) when someone cancelled it partway through creating Claude Platform resources. A colleague proposed rerunning the job immediately.

**Why the rerun was held.** An interrupted apply can leave an object that exists on the platform but has no entry in Terraform state, the record of what Terraform manages. A server error or a dropped connection can produce the same gap. In those two cases the provider declines to retry most creates, by design, in order to avoid duplicates. Applying again without closing the gap can create a second copy or fail.

**What the team did.**

1. It checked whether each object from the interrupted run existed.
2. For the one that did, it looked up the import ID on the resource's reference page in the Terraform Registry, added an `import` block, ran `terraform plan` to check the result, and ran `terraform apply` to finish the import.
3. It turned on provider logging for the next run, to record every request and response:

```bash
TF_LOG_PROVIDER=DEBUG terraform apply 2> provider.log
```

**Handling the log.** A reviewer asked for `provider.log` to be posted in the team chat, and the engineer read it through first. Within logged API requests and responses, the provider removes its own credentials and any field that the schema marks as sensitive. Redaction doesn't guarantee a clean file, so a secret placed in a different field or repeated in an error message can remain.

**Action item.** The rerun instructions now open with "check for the object, and import it if it exists."